**Profile: Aaron Dignan's Three Bets on Rowan**

Aaron Dignan is VP of Product & AI at Rocket Money, a personal finance app. In a Q&A with Anthropic about Rowan, the company's text-message financial assistant built on Claude, he set out his reasoning on a market, a model provider, and a planning horizon.

The first bet concerns who gets expert help with money. Dignan compared it to taking an Uber or a Waymo, which he described as doing what was reserved for a celebrity 20 years ago. Technology, in his view, gradually hands everyone what once belonged to the 1%. Since the most successful people keep a finance expert to look after things, Rowan aims to place that kind of help in everyone's pocket, including for people without the time, aptitude, or interest to sit in an app.

His second bet was on Claude. Co-founding an earlier AI automation platform had meant building integrations for every company's models, which he said produces an intuitive sense of how each one behaves. From that experience, he concluded that Claude's approach to agentic engineering kept producing higher quality and higher reliability and was the most natural to build on. He also named the rate of development, the consistency, and a philosophical position aligned with the team's own, and called the decision "an easy call."

The third bet is about timing. Rocket Money does not design only for today's models. Dignan said the planning assumption is that models get 10-20% better over the next couple of years, even without AGI or ASI (artificial superintelligence), and the team asks what managing money looks like in that world. He finds it unrealistic that people will still be picking up their phone to wonder what is happening with their money in two or three years.